**Q: I wrote my hooks for the Claude Agent SDK in Python a while back and remember everything being plain dicts, with no help from the type checker. Is that still the situation?**

That changed in version 0.2.166 of the Python SDK. The release added hook-specific typed output classes, so a hook implementation can work with precise type information in place of untyped dicts. The same release also filled in hook input fields that had been missing. Both sides of a hook were therefore covered: what comes in has the added fields, and what goes out has its own typed class. To use these types, upgrade to 0.2.166 or later.